**Is there a security baseline for everyone in the Cyber Defender Program, or does it all depend on whether we run a service or a product?**

There is a baseline for every Program Offering, whether it is a Managed Service or a Constrained Offering. The Anthropic Cyber Defender Program Requirements (version 1.0, effective November 16, 2026) oblige you to meet the "Cyber Verification Program Security Requirements" set out in the Cyber Verification Program Addendum. The ones that bind you are those for the access tier at which you make the Program Model available in your offering.

Anthropic may also give you additional written security requirements in connection with any other Program Model, and you must meet those too. The controls specific to Managed Services and to Constrained Offerings apply alongside this baseline.